**`CallToolResult` in the TypeScript Agent SDK**

`CallToolResult` is the MCP tool result type used in the TypeScript Agent SDK, and it comes from `@modelcontextprotocol/sdk/types.js`. Its one required field is `content`, an array of blocks. Each block has a `type` of `"text"`, `"image"`, `"audio"`, `"resource"` or `"resource_link"`, and its other fields vary by type. Two fields are optional: the boolean `isError`, and `structuredContent`, a JSON object that can be returned alongside `content`, including image blocks.

```typescript
type CallToolResult = {
  content: Array<{
    type: "text" | "image" | "audio" | "resource" | "resource_link";
    // Additional fields vary by type
  }>;
  structuredContent?: Record<string, unknown>;
  isError?: boolean;
};
```